**The "+" button and "Add files or photos" in Claude**

The "+" button sits in the lower left corner of Claude's chat box and opens a menu that includes "Add files or photos". Selecting that option lets you choose files from your device, and clicking "Open" attaches them. Claude also offers two other routes: files can be dragged and dropped directly into the chat window, and copied images can be pasted in from the clipboard.